How often your AI security server denies, how often calls to it fail, and when enforcement last stopped are all visible in Claude Enterprise Inference hooks. The share of verdicts that are denials is **Block rate**, shown while rollout is below 100 percent. The 2-minute average of webhook failures is **Failures per minute**. The time of the circuit breaker's latest trip is **Circuit breaker tripped**. Overall state is **Endpoint status** (Healthy, Tripped, Not enforcing, or Not configured before you save an endpoint), and individual failures are in **Recent errors**. Together they form the settings page's endpoint health area.